Intercepting your SDK client's calls to the Managed Agents API depends on the platform you use. Microsoft Foundry, Amazon Bedrock, Amazon Bedrock (bedrock-runtime) and Claude Models on Google Cloud (Google managed) list Anthropic SDK middleware support for the Messages API alone. On Claude Platform on AWS, the Claude API and Claude Models on Google Cloud (Anthropic managed), middleware also works with Managed Agents for all models, with beta status.